Marta has finished wrapping her clinic-scheduling vendor's API as a set of tools for a language model. She wants to test it but does not know what order to work in.

Anthropic's mcp-builder skill, in the anthropics/skills repository, gives a five-step process for creating MCP server evaluations in its MCP Server Evaluation Guide:

1. Documentation Inspection: read the target API's documentation.
2. Tool Inspection: list the server's tools and study them without calling them.
3. Developing Understanding: repeat the first two steps until the picture is good.
4. Read-Only Content Inspection: use the tools, without modifying state, to find specific content.
5. Task Generation: write 10 human-readable questions.

An LLM should be able to answer those 10 questions with the MCP server, and the questions must follow the guide's question and answer guidelines.